**What the Agent Battle bot is and what it reports**

The Agent Battle workshop, also titled "Claude Plays Minecraft", is part of Anthropic's `anthropics/cwc-workshops` repository. Layer 1 of the workshop is a bot server: a mineflayer bot connected to a vanilla Minecraft server. The bot exposes what its README calls an HTTP seam, two endpoints that a Claude tool-use loop will drive. `GET /state` describes the bot's situation, and `POST /action` makes it do something.

The bot server is open-source so that audience members can join the same Minecraft server during demos. One setting supports that aim, and the README describes it as load-bearing: `online-mode=false` in `server/server.properties`. It removes the Mojang authentication requirement, so a person can enter under any username without a Microsoft account.

A call to `GET /state` returns a JSON snapshot of this shape:

```jsonc
{
  "connected": true,
  "position": {"x","y","z"},
  "health": 20, "food": 20,
  "time_of_day": 6000,
  "dimension": "minecraft:overworld",
  "inventory": [{"name","count","slot"}],
  "equipped":  {"hand", "armor": {"head","torso","legs","feet"}},
  "nearby_blocks":   [{"name","pos","distance"}],
  "nearby_entities": [{"name","type","pos","distance"}],
  "busy": false,
  "last_error": null
}
```

The twelve top-level fields cover the connection, location, health and food, time of day and dimension, what the bot carries and wears, its surroundings, whether it is busy, and the last error.

One field is deliberately trimmed. `nearby_blocks` lists blocks within 16, but it keeps a single entry for each block type, namely the nearest one. Without that deduplication, the payload could fill up with hundreds of entries for stone.